At nine in the morning, Daniel deployed the Claude Office add-in to his accounting firm for the first time through M365 Admin Center. By mid-afternoon a partner is asking why nothing has shown up in Excel, and Daniel wonders whether he made a mistake.

The debug command of Anthropic's claude-for-msft-365-install plugin treats this as normal. When a deployment is fresh and less than 24 hours have passed, an invisible add-in is expected, because Microsoft's SLA for first-time deployment visibility is 24 hours.

About six hours in, Daniel is still inside that window, so the missing add-in is not yet a sign of a fault. He can tell the partner that Microsoft allows up to 24 hours for a first deployment to appear. That figure is for fresh deployments; updates to an existing add-in can take up to 72 hours.